Three tickets land on an IT administrator's desk, each from an employee who can't start a Claude Code cloud session. The wording differs, and the wording tells him where to look.

The first ticket quotes `Cloud sessions are disabled by your organization's policy`. An organization's policy can turn off cloud sessions in Claude Code, and this message means the policy does so.

The second quotes `Couldn't verify your organization's policy for cloud sessions`. Here Claude Code is reporting that it could not verify the policy, which is different from the policy saying no.

The third begins with `Cloud sessions aren't available:` and continues with the reason the organization's policy couldn't be loaded. The administrator should ask for the full text after the colon, since that part names the cause. Only the first ticket states that the policy disables the feature.